`inferenceBedrockSsoStartUrl`, `inferenceBedrockSsoRegion`, `inferenceBedrockSsoAccountId` and `inferenceBedrockSsoRoleName` are string MDM keys that configure AWS SSO for Bedrock in Claude Desktop. They hold the AWS SSO start URL, region, account ID and role name. Claude Desktop v1.6259.0 added all four on 2026-05-05. Those names apply to plist or registry deployment, while local-file or bootstrap remote configuration uses this JSON:

```json
{
  "inference": {
    "credential": {
      "ssoStartUrl": "<string>",
      "ssoRegion": "<string>",
      "ssoAccountId": "<string>",
      "ssoRoleName": "<string>"
    }
  }
}
```